**Wouldn't "check these screens against our design system" be enough of a prompt in Claude Cowork? Why spell out more?**

The recommended drift review prompt is longer for specific reasons:

```
Review the shipped screens and open PRs in this folder against our design system. For each one, list every place it drifts from our tokens, components, spacing, or interaction patterns, rate the severity, and suggest the system-compliant fix. Skip anything that already matches.
```

Naming tokens, components, spacing and interaction makes the checklist explicit. Asking for a severity on each finding tells triage what to fix this sprint. Saying what to skip keeps noise out, so the report holds only work to do. A fourth reason lies outside the wording: with reference files in the folder, tokens and inventory are read rather than remembered.